**The minimal default system prompt in the Claude Agent SDK**

The minimal default is the system prompt that the Claude Agent SDK uses when `systemPrompt` (TypeScript) or `system_prompt` (Python) is left unset. It covers tool calling and omits the rest of the `claude_code` preset's content, which is the prompt of the Claude Code CLI. The omitted material includes the preset's security and safety instructions. This default suits a thin tool-calling loop that has no agent persona, where the developer supplies all of the behavior in the user prompt.